**Turning your customer ID into a profile ID with Python**

Your database knows a customer as `cust_2abc3def`, but a request that bills the customer through Linked billing (Claude Platform OAuth, beta) carries a user profile ID such as `uprof_01HV9Z`. A user profile is the record in your organization that stands for the customer. With the Anthropic Python SDK, you get that ID from `client.user_profiles.create`:

```python
import anthropic

client = anthropic.Anthropic()
profile = client.user_profiles.create(
    name="Example Customer Inc.",
    external_user_details={"reference_id": "cust_2abc3def"},
)
user_profile_id = profile.id
```